JSON outputs, one of the two structured outputs features on Claude Platform, start from a description of the data that the developer wants. That description is written either as a JSON schema or as a type in the developer's programming language, and it is sent with the request. Claude then returns JSON that follows the schema. The JSON appears in the text content block of the response.